Firefox is the one browser from which cookies can be imported on all three operating systems, macOS, Windows and Linux; Chrome and Edge are listed for macOS only. Importing cookies keeps a user signed in, and the alternative is to sign in once for every session. These options apply to the side-panel browser that Anthropic built into Claude Cowork.